The OAuth app for a music-practice journal has just turned **Active**, and the team assumes the connector submitted alongside it passed too. In the Signing in with Claude beta, Anthropic can approve the app without approving a connector, so each connector's status needs its own look. The **Sign-up with Claude** column in the Claude Console shows **Test link only**, **In review**, **Live**, or **Not approved**, and Anthropic doesn't email the result. An approved connector reads **Test link only** until the **Continue with Claude** dialog box is turned on, so it shouldn't be resubmitted.

Had the team left the connector out while the app was already in review, **Submit for review** under **Connectors** on the **Settings** tab might have been available. Used from the organization's default workspace, it adds connectors to the same review.